**Worked example: bounded computation on a doubly-exponential recurrence**

The math-olympiad skill, part of Anthropic's claude-plugins-official repository, records a lesson (labelled bug #8) from problem A6, whose recurrence is

b_{n+1} = 2b_n² + b_n + 1.

Suppose this recurrence reaches deep mode, the skill's single focused agent that works with unlimited time after the standard workflow abstains. That agent is permitted targeted computation, namely modular arithmetic checks, enumeration of small cases and symbolic verification of identities, while exploratory brute force and unbounded recursion are ruled out. It begins from the reason for abstention: the gap the verifiers named or, if no solver claimed a complete proof, the partial results.

*The wrong move.* The agent tries to compute b_99 exactly. The sequence is doubly-exponential, and the skill puts b_99 at about 10^{2^98} digits. Such objects should never be computed exactly.

*The signal to stop.* Deep mode has a 60-second computation limit. A run that passes 60 seconds is probably unbounded, and the skill's instruction is to kill it and work symbolically.

*The better moves.* Three alternatives are named: work in ℤ/2^m (integers modulo 2^m), track only the valuation v_p(·), or prove the recursion modulo the quantity the problem cares about.

*Where enumeration does help.* Small cases are allowed up to n≤10. The deep agent is told that if brute force in that range reveals a pattern the tight-budget solvers missed, the pattern is the proof structure. This ties to the skill's argument for making deep mode mandatory after an abstention: when the answer involves √n or log n, pure reasoning often cannot see it, because the optimal structure is the asymmetric one.